Every hour that Ben's web-research agent runs, its history fills with old function output and earlier reasoning. He has a brittle script that trims these by hand.

The beta Messages API has a `context_management` parameter that controls how Claude manages context across multiple requests, such as whether to clear function results. Its `edits` array accepts three kinds of edit: `clear_tool_uses_20250919` clears tool uses, `clear_thinking_20251015` removes thinking blocks from older assistant turns, and `compact_20260112` automatically compacts older context at a trigger threshold, which defaults to 150000 input tokens.

```json
"context_management": {
  "edits": [{"type": "clear_tool_uses_20250919"}]
}
```

Ben replaces his script with the edits he needs. A request that sets `context_management` cannot also set the top-level `compaction` parameter.